**Choosing a chat-app quickstart for Claude Managed Agents**

Anthropic publishes three complete, runnable applications that combine Claude Managed Agents (beta) with a popular chat framework. All of them live in the `anthropics/claude-quickstarts` repository on GitHub, and they share one architecture. The framework draws the chat surface, while a managed session, which is a running agent instance, executes the agent loop on the server. That session keeps the transcript, runs tools in a sandbox and streams events for the front end to display.

The choice depends on what the interface has to do.

**If the agent may later need to live in a messaging app,** start from `managed-agents/chat-sdk`. It is a browser chat with a research analyst, built on Vercel's Chat SDK. Replacing the Chat SDK adapter carries the same handler over to Slack, Teams, Discord or WhatsApp.

**If a person should approve shell commands,** start from `managed-agents/assistant-ui`. This one is a spreadsheet analyst whose chat is assembled from assistant-ui primitives. Before any bash command runs, an Allow/Deny gate appears inline in the conversation.

**If answers should include interactive visuals,** start from `managed-agents/copilot-kit-ag-ui`. It is a personal finance assistant in a CopilotKit chat, and its custom tools draw interactive charts directly in the conversation. The AG-UI adapter for Claude Managed Agents connects every chat thread to a managed session and streams the replies token by token.

A team that already builds on one of the three frameworks (Vercel's Chat SDK, assistant-ui or CopilotKit) can use the matching directory as a working example of how that framework connects to a managed session.